Repeating the same rule for every task, like naming the branch to target, isn't necessary when Claude coordinates work in a Claude Code project. State the rule one time and each thread that Claude starts afterward begins with it. The place that carries such rules to new threads is the project's instructions, part of the Projects public beta for Pro, Max, Ultra, Team, and Enterprise plans.